**Decision guide: using the Binder Gauntlet back-tests when reviewing a panel**

The file `backtests.md` belongs to the Binder Gauntlet skill in the anthropics/life-sciences repository. Its scores are ipSAE values, a measure of predicted interface confidence, and "all three" is the mean over fast ESMFold2, full ESMFold2 and Protenix.

**If you want to know whether the screen separates binders from non-binders,** begin with the four controls in Part 3 of the rubric. The first back-test extends them to marketed antibodies, published de novo binders and format-matched decoys.

**If you want to know whether designs resemble proteins given to patients** on the properties a developability group computes first, use the second back-test. No answer key exists for miniproteins, so it offers computed descriptor ranges for a public panel of marketed, clinical-stage and research small proteins.

**If you want evidence about a particular design panel,** the back-tests do not supply it. Both were computed on the public PD-L1 sample target with open tools and without a design session, and they are meant as a description of the instrument and a yardstick.

**If an antibody-format protein scores near zero,** recall that three known PD-L1 binders did so. On "all three", the single-domain antibody KN035 scored 0.10, atezolizumab's variable region (Fv) 0.05 and 0.07, and durvalumab's 0.08 and 0.01, listed as heavy–linker–light then light–linker–heavy.

**If a high value comes from Protenix,** remember that the screen keeps the best of five seeds. In the back-test, Protenix's 0.85 for natural PD-1 came from a single seed, with four at 0.01. Avelumab's two orientations rested on two seeds and one seed, and BMS-936559 light–linker–heavy on one. Both ESMFold2 configurations placed each binder they recognised on all five seeds.